**I remember reading that Claude doubled productivity at Super Teacher. Is that right, and were there other numbers?**

That matches what Anthropic's case study on Super Teacher reports. It says Claude made the company's engineering and content teams 2x more productive, so the gain covers both the people writing software and the people making lessons for the elementary school tutoring platform. The case study gives a second figure as well: Claude automated 80% of the initial development work for software components. That 80% applies to the first stage of building a component, and at Super Teacher human engineers review the generated code before it is deployed.